**Multi-agent sessions in Claude Managed Agents**

A multi-agent session in Claude Managed Agents has one coordinator that delegates to a roster of agents, each running in its own context-isolated session thread. All threads share the sandbox, the filesystem and vault credentials. Tools, MCP and context are not shared. MCP servers are scoped to an agent, whereas vault credentials are scoped to the session and apply to every thread, so a credential must be supplied for each MCP server used across the agents. Typical patterns are parallelization, specialization and escalation.